`whiteboard_id`, the identifier used with Zoom's Whiteboard MCP server, is the URL segment that follows `/wb/db/` in a whiteboard link. The numeric segment after `/p/` is a page/subresource id and should not be used in its place. This mapping comes from the `zoom-mcp/whiteboard` skill in the partner-built Zoom plugin for Claude, which gives this example URL:

```text
https://us05whiteboard.zoom.us/wb/db/6iktP8hJT3e5qaCuwFuAGg/p/180968285929472
```

Here `6iktP8hJT3e5qaCuwFuAGg` is the `whiteboard_id`, and `180968285929472` is the page/subresource id.